**Q: Main org has EFS, linked org doesn't. How do I bring the second one in?**

If the linked organization doesn't process protected health information (PHI), open the **Enterprise Frontier Safeguards** page in the Verification Portal, click **Change** at the end of it, and answer the PHI question. On Claude Platform, accepting the terms gives access to Enterprise Frontier Safeguards (EFS, in beta) only to organizations that don't process PHI. Ask your Anthropic account team if **Change** or the question is missing.

One group must stop first. A company with a Business Associate Agreement (BAA) and Legacy Zero Data Retention (ZDR) must not answer **No** for its current organization, which might already hold PHI. Only Anthropic support can remove the no-PHI record once it exists.